A university or college that wants Claude for its students, faculty and staff under one comprehensive, university-wide plan is pointed to Anthropic's Education team. By Anthropic's account, Claude helps such institutions in three areas: advancing research, supporting teaching and learning, and making operations and student support systems run more effectively. The name of this institutional plan is Claude for higher education.